The Managed Agents API holds Beta status for outcomes and lists "All models" as its model support. It is the API named for this feature, in which a Claude Managed Agents session receives a description of the end result plus a rubric and works until the rubric is met or iterations run out. A developer starts one by sending an event like this to a session:

```json
{
  "type": "user.define_outcome",
  "description": "Build a DCF model for Costco in .xlsx",
  "rubric": { "type": "file", "file_id": "file_01..." },
  "max_iterations": 5
}
```